A litigation support specialist sees a demo built around a corporate buyout and assumes it has nothing to do with his boxes of case documents. A colleague who runs a product help desk assumes the same.

The README of Anthropic's knowledge-wiki quickstart says otherwise. The pattern, which reads a corpus once into a markdown wiki in a Claude Managed Agents memory store and answers from that wiki, fits any slow-changing corpus that agents query repeatedly. The README names three cases: M&A due diligence, which is the worked example, legal discovery, and support over product docs.

Two conditions define the fit. The documents change slowly, and agents ask about them again and again. Either person would run the tutorial once on the worked example and then point it at their own corpus.